Scaling your token-refreshing service to several replicas creates a hazard in Claude Platform Linked billing (beta). One replica could read a refresh token that another has already used, and sending it more than 30 seconds after that use ends the customer's connection. Allow only one refresh per customer at any moment. Across replicas, enforce this with a shared lock that spans the whole sequence, from reading the stored tokens to storing the new ones.